**Q: `claude mcp remove` in Claude Code says my server "may not have been removed" because `the file was not found`. If the config file isn't there, the server must be gone, right?**

Don't assume that. With `the file was not found` as the reason, the MCP server may still be configured. The message comes up when you remove a server from the `user` or `local` scope and Claude Code can't read `~/.claude.json` back afterward to verify the result. For a removal, the text says `may not have been removed` and closes with `then remove the server again if it is still listed`. Check with `claude mcp get <name>`, from the server's project directory if it is `local`-scoped, and repeat the remove command if the server still shows up.